A few long-running agent sessions may send very few requests to the Claude Managed Agents (beta) endpoints while their model consumes many tokens. The requests count against per-organization requests-per-minute limits that are kept separate from the Messages API token limits. The tokens are a different matter: whatever inference happens in a session still comes out of the organization's standard allowance for input and output tokens per minute, known as the ITPM and OTPM limits.